**Smart Embed approved domains**

Approved domains for Zoom Phone Smart Embed are configured in the Zoom Marketplace app settings, not in the `.env` file. The Zoom Phone environment variable reference in the partner-built Zoom plugin for Claude states this in its notes. The two Smart Embed keys that the reference does place in `.env` serve other purposes: `ZOOM_PHONE_SMART_EMBED_URL` overrides the iframe URL, and `ZOOM_PHONE_SMART_EMBED_ORIGIN` sets the allowed postMessage origin.